Claude Opus 5.6 works with the Resumable Messages beta on Claude Platform on AWS. Three other cloud offerings leave it off their lists for the feature: Amazon Bedrock, Amazon Bedrock (bedrock-runtime) and Microsoft Foundry (hosted on Azure). Their Opus entries are Claude Opus 5.5, Claude Opus 5 and Claude Opus 4.8. Resumable Messages let a long Messages API response pause and finish in a later request instead of starting again.